A developer of a fantasy role-playing game, built on Claude Sonnet 5.6, gets a 400 error saying that a block `is bound to a different conversation`. She searches her code for mixed-up player sessions and finds none.

The wording refers to the prefix check, which the API reference calls the conversation check. Models with preserved thinking, including Claude Sonnet 5.6, record a fingerprint of each thinking block's prefix in the block's `signature`. The prefix is what came before the block: `system`, `tools`, and every earlier message. If that content differs when the block is sent back, the check fails, even within the same player's story. Her game rewrites the system prompt whenever the party enters a new region, which is enough to trigger it. Keeping `system` fixed and appending the region's instructions as a `role: "system"` entry in `messages` avoids the failure.